**Waiting out the date does not unblock the save**

Letting an attestation run to its end date will not make claude.ai accept the save, because the refusal outlasts that date. What does happen is that the attestation ends on schedule while a reply is pending, with Anthropic keeping the attestation and its comment in storage. This is how a refused renewal behaves on the Security posture page when a comment is hidden or could not be loaded: the end date is never moved.